# Environment variables in Claude Code's `.mcp.json`

Claude Code reaches external tools through servers that speak the Model Context Protocol (MCP). Project-scoped servers are stored in `.mcp.json` at the project root, a file that teams check into version control. Because one file serves many machines, Claude Code expands environment variables inside it, so machine-specific paths and secrets such as API keys can differ from person to person while the configuration stays shared.

Five fields of a server entry accept a reference: `command`, `args`, `env`, `url` and `headers`. A reference takes one of two forms:

| Form | Result |
| - | - |
| `${VAR}` | The value of `VAR` |
| `${VAR:-default}` | The value of `VAR` when it is set, and `default` when it is unset |

This entry uses both:

```json
{
  "mcpServers": {
    "api-server": {
      "type": "http",
      "url": "${API_BASE_URL:-https://api.example.com}/mcp",
      "headers": {
        "Authorization": "Bearer ${API_KEY}"
      }
    }
  }
}
```

With `API_BASE_URL` unset, the address is `https://api.example.com/mcp`. A developer who sets the variable gets that value with `/mcp` appended. The bearer token comes from `API_KEY`. Certain credential variables, such as `ANTHROPIC_API_KEY`, are an exception: in a remote server's `url` and `headers` they read as empty.

Inspecting a server shows the reference, not the value behind it. For servers in local, project or user scope, `${VAR}` appears by name in the output of `claude mcp list` and `claude mcp get`, and in the URL or command line of the server's `/mcp` detail view. A server that an organization supplies through the `managedMcpServers` setting is displayed differently: those same places show only the host part of its URL.